Yusuf, an observability engineer, moved Cowork's telemetry to a different path on the same collector. His change report compares before and after values, found them equal, and labeled the update "no change."

The report reads `org_cowork_otlp_settings_updated` from the Claude Compliance API activity feed, and the equal values are expected. `previous_otlp_endpoint` and `new_otlp_endpoint` record only the scheme, host and port of the OpenTelemetry export endpoint. The path, query string, user name and password are not recorded.

```json
{
  "previous_otlp_endpoint": "https://collector.example.com:4318",
  "new_otlp_endpoint": "https://collector.example.com:4318"
}
```

The previous and new values can be the same even though the endpoint changed, for example when only its path changed. Yusuf's report should not conclude "unchanged" from matching strings, and it cannot recover the old or new path from this activity.